**Q: I'd like my meetings shown as a week calendar and also as a plain list in the email agent demo from claude-agent-sdk-demos. Do I have to keep two copies of the data?**

One copy is enough. Under the email agent's UI State and Components Specification in anthropics/claude-agent-sdk-demos, the same UI state (persistent, structured application data) can power multiple different visualizations. Each component names the state it uses through `stateId`:

```typescript
interface ComponentTemplate {
  id: string;
  name: string;
  description?: string;
  stateId: string; // Which UI state this component uses
}
```

The meeting calendar example in that design matches your case. It defines one state with the ID `meeting_calendar` and lists three components for it: a week calendar, a list of upcoming events and a timeline view.